`k12-lesson-differentiation`, a Claude for Teachers skill that adapts existing K-12 lessons by proficiency level, has two kinds of trigger. The explicit kind is a request to differentiate, tier or scaffold a lesson. The implicit kind is a signal such as "my students are at different levels". Its description also fixes the timing: the skill is to be loaded before Claude asks the teacher any clarifying question about the lesson, the tiers or the students' levels.